An inventory developer has two pick lists in her Model Context Protocol (MCP) server. One holds shirt sizes: "Small", "Medium" and "Large". The other holds warehouse codes such as "WH-04", which mean nothing to new staff. She is unsure whether both lists need separate labels.

Only the second one does. MCP proposal SEP-1330, created on 2025-08-11, introduced the distinction between untitled and titled enums, an enum being a fixed list of allowed values. An untitled enum fits when the values are human readable and fine to display as they are, which covers the sizes. A titled enum gives each value a display title and fits when the values are not optimal for display, so "WH-04" can appear as "North warehouse".

The proposal is preserved as a historical record, and the current MCP specification and its changelog are authoritative.